**Which MCP sampling types are on the way out?**

A developer who builds sampling messages, tool calls or tool results for the Model Context Protocol (MCP) `sampling/createMessage` method is working with deprecated types. Protocol version 2026-07-28 deprecated them through SEP-2577, with a guarantee that the specification keeps them for a minimum of twelve months. The deprecation covers the message type `SamplingMessage`, its content union `SamplingMessageContentBlock`, the tool selection setting `ToolChoice`, and the two tool blocks `ToolUseContent` and `ToolResultContent`.